Analytics APIs is the plural name for Claude's reporting APIs that cover either Claude Code use or how people use Claude in Claude Enterprise, the offering for Claude apps such as claude.ai. They should not be confused with the Usage and Cost Analytics API, whose job is reporting token usage and cost for Claude Console and Claude Enterprise organizations. A program obtains an admin credential before using either.